**Q: What comes back after posting events to a Claude Managed Agents session? The agent's answer?**

The response describes your own events, not the agent's reply. The Claude API's beta Send Events endpoint (`POST /v1/sessions/{session_id}/events`) returns a `BetaManagedAgentsSendSessionEvents` object. Its `data` array lists the events that were successfully sent to the session. The field is optional, so code that reads it should handle its absence. A 200 response to one user message looks like this:

```json
{
  "data": [
    {
      "id": "sevt_011CZkZGPp1iBcp4kaQSihUm",
      "content": [
        {
          "text": "Where is my order #1234?",
          "type": "text"
        }
      ],
      "type": "user.message",
      "processed_at": "2026-03-15T10:00:00Z"
    }
  ]
}
```

Here the sent message comes back with an `id` and a `processed_at` timestamp.